A university's systems developer is building a dashboard for tidying up its Claude Enterprise organization. The design has buttons to rename any faculty group and to edit the permission sets that the university defined for itself.

Two of those targets are outside what the Admin API can change. Groups with `source_type: "scim"` come from the university's identity provider, which owns their name and membership, so edits belong there. Custom roles, the organization's named sets of permissions, are managed in claude.ai organization settings, and the API only reads them.

The dashboard can still display the roles, using a key with the `read:members` scope. In the Python SDK:

```python
client = anthropic.Anthropic()

roles = client.beta.organization.rbac_roles.list(limit=20)

for role in roles:
    print(f"{role.id}: {role.display_name}")
```

Rename buttons make sense only for groups that the identity provider did not provision.